**Q: I assumed the MCP Inspector's baseline check compares every number in the load summary as a percentage change. But my saved run had zero errors, so how can it compute a change from zero?**

**A:** It doesn't compare everything, and it doesn't treat errors as a relative change. A load run with `--load-baseline` compares four figures:

- p50 latency of the successful calls, by relative change
- p99 latency of the successful calls, by relative change
- `okThroughput` (calls per second that succeeded), by relative change
- the error rate, in percentage points

The error rate is handled differently for the reason you spotted. A healthy baseline's error rate is usually `0`, and any relative change from `0` is infinite, so the Inspector measures the difference in percentage points instead.